A backend engineer named Tomas is in a local session in the Claude Desktop Code tab when Claude suggests repairing a flaky test. He wants it handled on the side, with a different model and its own worktree.

On the current layout of the Code tab, the suggestion carries a **Start session** button, which runs the task in a separate session. It is available in local, SSH, and cloud sessions. Tomas clicks **Options** before **Start session**, because that is where he can change the environment, model, worktree, or permissions of the new session.

Had he left the environment alone, the new session would use the same one as his current session, which is the default when starting from a local or SSH session. In those two cases the new session is also listed under the originating session in the sidebar.